`message.parsed_output` returns the typed result of a structured outputs request in the Claude Ruby SDK. Structured outputs make Claude's response follow a JSON schema, and the schema here comes from an `Anthropic::BaseModel` subclass passed as `format` inside `output_config`. The value returned is an instance of that class.

```ruby
class FamousNumber < Anthropic::BaseModel
  required :value, Float
end

class Output < Anthropic::BaseModel
  required :numbers, Anthropic::ArrayOf[FamousNumber]
end

message = client.messages.create(
  model: Anthropic::Model::CLAUDE_OPUS_5_6,
  max_tokens: 1024,
  messages: [{ role: "user", content: "give me some famous numbers" }],
  output_config: { format: Output }
)

message.parsed_output
```

This request to Claude Opus 5.6 yields an `Output` object from the last line.